`zoom_sdk_dotnet_wrap.dll` is the C++/CLI wrapper layer in the Windows design from the Zoom plugin's guide "SDK Wrappers and GUI Integration", found in Anthropic's knowledge-work-plugins repository. It sits between a C# application and the native Zoom SDK and holds three things: managed ref classes with `^` handles, native C++ classes that call the SDK, and event bridging that runs from `std::bind` to C# delegates.